A Claude Code conversation holding images or documents can reach a state where the API keeps refusing requests, citing too many or oversized images, or unsupported parameters. There are two manual ways out: a double press of Esc, which lets you step back past the turns that introduced the files, and the `/clear` command, which starts over. The error in question reads `API Error: 400 Request rejected as unprocessable by the model`, and its text is written by the API, not by Claude Code.